**Kling 3 Pro and Seedance 2.0 R2V compared**

QuickDesign's command-line tool can generate video with both Kling 3 Pro and Seedance 2.0 R2V (reference-to-video). The judgments below come from the QuickDesign skill's model page for `kling-3-pro`.

| Aspect | Kling 3 Pro, relative to Seedance 2.0 R2V |
|---|---|
| Image input | It accepts a single `--image` and has no reference grammar. |
| Prompt style | With no `@Image1` grammar, description carries more weight. |
| Camera direction | Camera-motion verbs work better than in Seedance. |
| Audio | `generate_audio` is supported, but the voice is generally weaker for speech. |
| Voice continuity | There is no `--reference-audio` continuity. |

On references, Kling 3 Pro is the more limited model. A prompt cannot point to an image with a tag such as `@Image1`, so the words have to do more of the work than they do with Seedance R2V. The skill's advice for Kling is short: "Be more verbal."

Motion is where Kling 3 Pro leads. Phrases such as "slowly zooms in", "pans left" and "tracking shot" are more effective with it, because the model produces cleaner cinematic motion when given explicit direction.

Speech goes to Seedance. The skill rules out Kling 3 Pro for spoken-script UGC (user-generated-content video), giving two reasons: Kling's text-to-speech is weaker than Seedance's native voice, and it offers no `--reference-audio` continuity. For talking-avatar work, the instruction is always to start with Seedance R2V.